**I hunted for something like a setter on the agent object to swap its instructions and found nothing useful. Using the Java SDK with Claude Managed Agents. What am I missing?**

The new instructions go into a params builder, not onto the agent object. An agent's instructions are its system prompt, and `AgentUpdateParams` has a `.system(...)` builder method that replaces it. Supply the agent's version with `.version(...)`, build the params, and pass them to the beta `update` call along with the agent ID:

```java
import com.anthropic.models.beta.agents.AgentUpdateParams;

var params = AgentUpdateParams.builder()
    .version(agent.version())
    .system("You are a helpful coding agent. Always write tests.")
    .build();
var updatedAgent = client.beta().agents().update(agent.id(), params);
```

Because the agent is immutable per version, the new prompt does not alter the existing version. The change produces a new one, available as `updatedAgent.version()`.